**`BetaToolRunner.removeTools()` (Anthropic TypeScript SDK)**

`removeTools()`, part of the `inline-tools-2026-09-15` beta, accepts either the tool objects or their names. The tool runner stops running the tool straight away. If the model has already called it in the message you are handling, the tool isn't run and that call gets the same "not found" error result as a call to an unknown tool. Calls that have already started still finish. For a server tool, which the API runs, removal only tells the model.

```ts
runner.removeTools(queryDatabaseTool);
runner.removeTools('query_database'); // by name
```